**Question:** I raised the retention keys in our MDM profile to keep some users' Claude Desktop on third-party (3P) sessions, but their devices also use a bootstrap server. Is that enough?

**Answer:** No. Devices that use a bootstrap server ignore these keys in the MDM profile, so the change has to be in the server's response. Whichever of the two applies, set `chatSessionRetentionDays`, `taskSessionRetentionDays`, and `codeSessionRetentionDays` to `3650`, the longest period, or leave all three out, in which case sessions stay until the user deletes them. macOS has one more rule: if the Macs get these keys from an MDM profile and have a machine profile for the app, edit the machine profile, then take the three keys out of any user profile.